# Cowork questions and answers for Claude Desktop v5.11492.0

These answers describe Cowork changes released on 2026-11-12.

**How do I save a task's file somewhere else?**
Open the file's menu and choose Download. The release added that item for files from tasks that run on your computer, and you decide where the copy goes.

**Why was the folder path I entered refused?**
The path probably runs through a link. When you connect a folder by path to a task running on your computer, Claude checks for links inside the folders that such tasks use. If the path crosses one that leads outside its folder, the path is refused. Select the folder where it actually sits, not a link pointing to it.

**Can Claude still download packages?**
Yes. Downloads from `registry.npmjs.org`, `registry.yarnpkg.com` and `crates.io` continued to work, and so did `npm audit`.

**Can Claude publish a package or log in to one of those registries?**
Not in an affected task. On those three hosts, the commands Claude runs have their publish, login and other requests refused.

**Does the registry limit apply to everyone?**
No. A task whose Domain allowlist is "All domains" is outside it, and so is any third-party deployment.